**My plugin's scan came back `errored` with `scan_invalid_archive`. Can I just rerun it?**

Rerunning won't help. In the Plugins API, that `reason` on a version's `content_scan` object means the content scan refused or could not process the archive, so it never checked what the files say. You have to change the files and store a new version.

Two known causes are worth checking. One is very repetitive content. The other is a pair of file paths that differ only in letter case, Unicode normalization, or trailing dots and spaces. A plugin synchronized from Git can end up this way, for example with both `Read.md` and `read.md`, and renaming one of them fixes it.

Requests that send the `ce-plugins-2026-09-01` beta see this reason written with hyphens in place of underscores.